**Q: We build software that government offices use. What does Anthropic suggest building on Claude for products like ours?**

Anthropic presents a use case of shipping agentic features, built on Claude, into the products government organizations already use. The features it describes check applications against local code, draft decisions, and log every step for audit. It attaches a condition to that workflow: a person reviews before anything goes to the applicant. The software therefore produces a draft decision and an audit log, and a human looks the work over before the applicant receives it. Anthropic's Claude for government page lists this under "Build the next generation of government software".